Each Monday, Chiara sits with Claude and walks it through the same data-cleaning routine, one message at a time. It helps, but only while she is at the keyboard, and the moment she leaves for the animal facility the work stops.

The Claude Academy course AI Fluency for Scientists (beta) names this limit: in a chat you direct every step, so the AI saves time only while you are there. Its section "Learn to work agentically" shows how to hand over a whole workflow and how to tell whether the result can be trusted. By the end of that section, Chiara would have a tested skill that does part of her work the way she would do it, and an agent that reports on her field every week.